"You in the middle" is a role described in AI Fluency for Scientists (beta) on Claude Academy. The scientist keeps the one step where their judgment matters most and protects it. In the course's example workflow that step is interpreting the results, while the AI frames the question, searches the literature, plans the analysis, runs the analysis and drafts the write-up. As in all five of the course's roles, the scientist is still accountable for the work.